The maintainer of a photo-archiving project has a cleanup command she never wants run in her repository. It deletes files with a tool other than `rm`, and so far her workaround has been to remind Claude about it at the start of every Claude Code session.

A deny rule is the right control. Deny rules are permission rules added on top of a permission mode to block specific tools. Claude Code's critical-path check, which protects directories such as the home and working directories, looks at `rm` and `rmdir` and can miss commands. A deny rule doesn't depend on it: when the rule matches the command, it blocks the command whether or not the check recognizes it. Deny rules also apply in `bypassPermissions` mode.

One exception remains. A mod she has installed can still approve some of those calls.